**Who allowed those shell commands?**

Kenji has just deployed his first runner and written no permission rules. In a test session Claude runs shell commands without asking, and he searches his image for the setting responsible.

He won't find it there. In Claude Code self-hosted environments (public beta on Team and Enterprise plans), sessions execute on your infrastructure, but Anthropic's control plane sends each session's tool list and permission rules with the work payload. The default configuration pre-approves routine tool calls, including `Bash`. In Accept edits mode, Claude can also make most file edits in most cloud sessions without asking. A call that nothing pre-approves prompts through the session UI.

Because `Bash` network requests also run with no human in the loop under these defaults, the network boundary around Kenji's session containers limits where they can reach. To deny specific tools, he can append `--disallowed-tools` after `"$@"` in a wrapper script.